List Federation Rule Workspaces in the Claude API responds with an object that has two fields. `data` is an array of `FederationRuleWorkspace` objects covering the workspaces where the federation rule is explicitly enabled. `next_page` is typed as a string or null and defined as an opaque cursor for the next page, but on this endpoint its value is always `null`, as everything is returned at once.